**Q: A session is running in the project right now. What happens to it if I call Delete project?** It's a Claude Enterprise project with `is_coordinated: true`.

**A:** That flag marks a project in the new projects experience, and a successful Delete project call in the Compliance API stops a session that is running. The call deletes the project along with its remote sessions, its attachments, and the memory that Claude keeps for the project. After it succeeds, the Compliance API no longer returns what was deleted, and the stored content is then erased. Some content can still remain, such as some remote sessions, artifacts that the sessions published, and files left on users' computers. Export anything you need beforehand, since the delete cannot be undone.